When several detailed tool definitions go out unchanged with every Claude API request, they can be cached so that Claude does not process them repeatedly. Prompt caching handles this with one marker on the final entry of the tools list. In Python, where `last_tool` holds the schema of that final tool:

```python
last_tool["cache_control"] = {"type": "ephemeral"}
```

The marker is the `cache_control` field, and its type is `ephemeral`.